**Q: I'm new to the commerce-agents repo. How does the merchant agent propose a price cut or a listing edit, and what does it need first?**

It uses one of five staged-write tools on the merchant-mcp-server in anthropics/commerce-agents. These stage a change; the live write is a separate tool, `apply_change`. All five are subject to guardrails, and they depend on provenance, the record left by earlier read tools:

- `stage_listing_update` needs provenance plus a `get_listing` read.
- `stage_price_update` needs provenance.
- `stage_inventory_action` needs provenance.
- `stage_promotion` needs provenance and is subject to a depth cap.
- `stage_campaign` needs provenance when it names a campaign.

For your two cases, a price cut goes through `stage_price_update`, and a listing edit goes through `stage_listing_update` after the full record has been read with `get_listing`.